A scientist who works in Claude through an institution may find that Claude is keeping no notes of its own between chats. One possible cause is that the institution has disabled Claude's memory, though it can also simply be off for that user. Context can still be managed another way: the scientist keeps a folder of files that Claude can open and maintains it personally.